**Q: I'm new to the Claude API and keep seeing an "effort" setting mentioned for Claude Fable 5.2. What does it actually control, and what values can I pick?**

Effort is a level that governs how much work Claude Fable 5.2 puts into a request. It affects four things: how much the model thinks, the number of tool calls it makes, how long a turn takes to finish, and how many tokens get used.

There are five levels, from least to most: `low`, `medium`, `high`, `xhigh`, and `max`. Treat the level as something you tune together with your prompt. When you test a prompt for an agent or a chat feature, test the effort level in the same pass.